**If I leave every permission setting untouched, which calls in Managed Agents go through without anyone checking them?**

Two groups do. The built-in agent toolset in Claude Managed Agents (beta) defaults to the `always_allow` permission policy, so calls to tools such as `bash` and `write` run with no approval step. Custom tools, the ones your application implements, have the same default, and every call is passed to your application without a check. You can change the toolset's fallback in `default_config`, as this Python tool definition does:

```python
{
    "type": "agent_toolset_20260401",
    "default_config": {
        "enabled": False,
        "permission_policy": {"type": "always_ask"},
    },
}
```

That snippet also disables the built-in tools by default, so enable the ones you need in `configs`. For custom tools, execution happens in your code, so run only the calls that were allowed.